**Checking a model option before committing**

Deshawn is a backend developer building a customer-support assistant for a furniture retailer. His design calls for Claude Opus 5.5 with its speed option turned on, and his manager has just told him that the company will reach Claude through its Google Cloud project. He needs to know whether his design survives that decision.

The option is called fast mode, and Anthropic's changelog states that fast mode is available for Claude Opus 5.5 on Claude Models on Google Cloud (Anthropic managed). That product is the Claude API, run by Anthropic and reached through a customer's Google Cloud project, with Google Cloud IAM for access and Google Cloud Marketplace for billing. Claude Opus 5.5 is the model that the announcement names for fast mode there, so Deshawn can keep both his model choice and fast mode in the plan.